**Which organization can bill linked customers**

An app that wants customers' Claude organizations to pay for its Claude API requests must bill them from an organization that pays Anthropic directly. This condition of Claude Platform linked billing (beta) applies to your side of the arrangement: without a direct billing relationship with your organization, Anthropic can't charge customers on your behalf. Attempts from such an organization fail with no error code, as a 403 `permission_error`.